**Decision Guide: Which Compliance API Sandbox Do You Need?**

The test environment for a Compliance API integration depends on which endpoints the integration calls.

**Choose a standalone Claude Console test organization if you only read the Activity Feed.** The Activity Feed is the log of resource events, and testing it needs no Claude Enterprise organization. An organization admin turns on the Compliance API for an eligible standalone Console organization, creates a new Admin API key, and queries the feed with it.

Confirm eligibility before planning around this route. Open the organization's Compliance page at `platform.claude.com/data-controls/compliance`. A page-not-found error, or a page without the **Compliance API** section, means self-service enablement is unavailable to that organization.

**Choose a linked pair if you call any content endpoint.** Covering every endpoint takes a Claude Enterprise sandbox organization and a Claude Console organization under one parent. Each key type then has its job:

| Key | Exercises in the sandbox |
| --- | --- |
| Admin API key | Activity Feed |
| Compliance Access Key | chat, file, project, and session endpoints |

This arrangement uses the ordinary parent structure. A Claude Enterprise parent organization can have many claude.ai and Claude Console organizations linked beneath it, for example one for production and another for staging. Identity, SSO (single sign-on), and SCIM are common to all of them. Billing, members, projects, and API keys belong to each organization separately.

A test organization gets no special procedure: enabling the Compliance API on it works exactly as it does on a production organization.